An operations manager with no legal training finds a competitor copying her company's catalog and wants to send a threatening letter today. The infringement-triage skill in Anthropic's ip-legal plugin (claude-for-legal repository) has a non-lawyer gate for users like her. Before issuing output, it has Claude read `## Who's using this`. If the role is Non-lawyer, the output warns that it is a research triage, not legal advice, and that acting on it alone has legal consequences. The named risks include Rule 11 sanctions for a baseless assertion, declaratory-judgment exposure for a threatening letter, treble damages on the patent side and fee awards in unfair-competition cases.

She still receives the triage, delivered alongside a 1-page brief to bring to an attorney. The brief covers the right at issue, posture, facts and evidence, factors surfaced, defenses flagged and three questions to ask.